**Remote sessions that fail after laptops update**

A university lab runs its code on shared servers, and researchers reach them from Claude Desktop over SSH. The lab's sysadmin installs software on those servers by hand from an internal mirror. In December 2026, researchers with freshly updated laptops couldn't start their remote coding sessions.

The servers lacked a required version. Claude Desktop v18.19841.1 (2026-12-01) changed the Claude Code version that SSH hosts need to 2.1.334. Administrators who install Claude Code on their SSH hosts themselves, or serve it from their own mirror, had to add 2.1.334 before computers updated. Until they did, updated computers might not start or reach SSH sessions on those hosts.

The sysadmin's remedy was to add Claude Code 2.1.334 to the mirror and the hosts. The intended order was hosts first, then the computers.